# Worked example: linting after every file edit in Claude Code

A developer wants a lint script to run each time Claude writes or edits a file, and at no other time. Claude Code hooks do this. A hook is a user-defined action that runs automatically at a chosen point in a session, and it is configured in a JSON settings file:

```json
{
  "hooks": {
    "PostToolUse": [
      {
        "matcher": "Edit|Write",
        "hooks": [
          {
            "type": "command",
            "command": "/path/to/lint-check.sh"
          }
        ]
      }
    ]
  }
}
```

**The event and matcher.** `PostToolUse` is a tool event, so its matcher filters on the tool name. `Edit|Write` selects those two tools. Not every event can be filtered this way. If the same `matcher` line were placed under an event with no matcher support, such as `Stop`, Claude Code would silently ignore it.

**The handler.** Every object in the inner `hooks` array is a hook handler, the thing that runs once the matcher matches. Its `type` is one of five values: `"command"`, `"http"`, `"mcp_tool"`, `"prompt"` or `"agent"`. This one is a command hook, so `lint-check.sh` reads the event's JSON input from stdin and reports back through its exit code and stdout. With `"http"`, Claude Code would instead POST that JSON to a URL and read the result from the response body, in the same JSON output format that command hooks use.

**Narrowing further.** On tool events, a handler can carry an `if` field written in permission rule syntax, which tests the tool name and its arguments together. Adding `"if": "Edit(*.ts)"` to the handler makes it run only for TypeScript files. The same field works for shell commands: `"Bash(git *)"` runs a handler when any subcommand of the Bash input matches `git *`.